**Q: Is scaling the new install back up mandatory to finish a certificate option change on a Claude Enterprise MCP tunnel, and when would I do it?**

It's optional, it applies to Helm, and it's the last step. During the overlap, the second install may run with a lower `gateway.replicaCount` so that all installs stay within three tunnel clients (pods and hosts). Remove the first install, add back any hosts that you removed earlier, and then raise the second install's `gateway.replicaCount` to the value that the first install had. For instance, if the first install ran two pods and the second was set to `1`, raise it to `2`. Editing the value isn't the whole step, because you also apply the change.